**Fixing one paragraph without wrecking the formatting**

Every time Dele, a grant writer, pastes a rewritten paragraph back into his proposal, the font changes and the numbered list restarts. He spends longer repairing the layout than improving the prose.

Editing selected text in Claude for Word solves this. The add-in, generally available on Pro, Max, Team, and Enterprise plans, works inside Word itself. Dele selects the passage and tells Claude what to change, for example "Tighten this paragraph and drop the passive voice."

Claude edits only the selection and preserves the surrounding styles, numbering, and formatting. The new text inherits the paragraph style, font, and numbering of the content around it, so the revised paragraph looks like the rest of the proposal. For a dense methods passage, he could select it and ask, "Simplify this section for a non-technical audience."